# Decision Guide: Set, Change or Remove a Managed Agents Session Budget

A session budget in Claude Managed Agents (beta header `managed-agents-2026-04-01`) is a hard ceiling on what one session can spend. Three operations exist, and two of them involve choices that cannot be revisited.

**Might this session ever need a cap?** If so, set one at the start. Budgets are create-only, which means `POST /v1/sessions` is the sole place to add one. A session started without a budget cannot gain one afterward. This field in the create body limits the session to $25.00:

```json
"budget": {
  "type": "limit",
  "max_list_cost": { "amount": "2500", "currency": "USD" }
}
```

**Is the existing cap the wrong size?** Change it. Send `POST /v1/sessions/$SESSION_ID` with a replacement value, where the amount is a string of cents:

```json
{ "budget": { "type": "limit", "max_list_cost": { "amount": "4000", "currency": "USD" } } }
```

Raising and lowering are both allowed. Either way, the new cap must exceed the list cost that the session has already consumed. A session that has used $18.00 could be lowered from $25.00 to $20.00, but not to $15.00.

**Should the session run with no cap for the rest of its life?** Only then remove the budget, by posting this body to the same URL:

```json
{ "budget": null }
```

Removal works in one direction. After the budget is gone, that session can never have one again.

**What if you are unsure between raising and removing?** Raise the cap. A higher limit gives the session more room and leaves a budget in place that you can adjust later, while `null` ends that option permanently for the session.